The competitive-brief skill in Anthropic's product-management plugin ends with a Follow Up step that runs after the brief is generated. Claude asks whether the user wants to dive deeper on any part of the brief, then makes four offers: a one-page summary for executives, sales battle cards for competitive deals, a "how to win against [competitor]" guide, and a monitoring plan for competitive moves.